**Q: With the Agent SDK runtime of the commerce-agents shopping agent, I assume I have to deploy the storefront tools as a separate MCP server. Correct?**

No. In `shopping_agent_sdk`, the MCP server runs inside your own process. The Claude Agent SDK starts the Claude Code CLI, which runs the loop, caching and a `Skill` tool that reads `.claude/skills/<flow>/SKILL.md`. When the model uses a store tool, the CLI makes an `mcp__storefront__*` call to the host process. There, `shopping_tools.py` is an in-process MCP server over `ShoppingToolExecutor`, and `agent.py` holds `make_options()`, which builds the options, and `run_turn()`, which sends and collects. The store behind the tools is a `StorefrontBackend`: `MockRetail` by default, and your own implementation in production.